**A plugin I want for Claude Code won't install because of a bad manifest. I'm new to this. Is there something I can do on my end to get it installed anyway?**

No. A plugin whose manifest, `.claude-plugin/plugin.json`, is corrupt (not valid JSON) or invalid (fails the schema) can't be installed until its author fixes that file. If you didn't write the plugin, report the message to the owner of the marketplace, the catalog you tried to install it from.

If you are the author, run this in your shell:

```shell
claude plugin validate <plugin-directory>
```

The command shows the same error together with the offending path, so you can locate the problem and correct the file.